# Handover note for the next on-call engineer

Our Kubernetes deployment of self-hosted Claude Managed Agents runs the egress gateway, `cma-egress`, which is the proxy between sandboxes and the internet. These four situations are worth knowing before your shift.

**Helm halts on `.spec.replicas`.** This can happen during `helm upgrade cma kubernetes/chart --namespace cma -f cma-values.yaml --wait`, the upgrade that enables the gateway for sandboxes. Run `kubectl -n cma scale deployment cma-dispatcher --replicas=1`, then rerun the upgrade.

**Every request fails with `503`.** Suspect the cluster network first. The gateway distinguishes sandboxes by pod address, and anything that rewrites those addresses, such as kube-proxy's `--masquerade-all` option, is the probable cause.

**You need to verify the API endpoint values.** Compare `egress.gateway.apiServerCIDRs` in `cma-values.yaml` with the output of `kubectl get endpoints kubernetes -n default`, which shows addresses and port. A port other than 443 calls for `egress.gateway.apiServerPort`. The exception is a cluster where Amazon VPC CNI enforces network policy: there the port setting stays `443`, and the `CLUSTER-IP` from `kubectl get service kubernetes -n default` joins the list as a `/32`.

**The certificate nears the end of its 825 days.** Wait until no session is running. Rerun the full installation step that creates the certificate authority and the gateway key, and extend all four `kubectl create` lines with the same suffix, as in this one:

```bash
kubectl -n cma create secret tls cma-egress-ca --cert=egress-ca.crt --key=egress-ca.key --dry-run=client -o yaml | kubectl apply -f -
```

Both items are generated fresh, so the old `egress-ca.key` isn't needed. Delete the new one afterward, since its holder can impersonate any website to the sandboxes. Finish with `kubectl -n cma-server rollout restart deployment -l anthropic.com/role=server` and `kubectl -n cma rollout restart deployment/cma-egress`.